A recommended first task in Claude Cowork has four steps. Point Claude at a folder of real work, or copy its contents into a new folder if using the live one feels premature. Connect one app. Ask Claude for a brief on what the folder contains and how the documents relate to one another. Then read the brief and check it against your own knowledge. Use real material and not toy files, since Cowork is only as useful as the context it has.